**I pressed Shift+Tab to get out of plan mode in Claude Code and it approved the plan instead. What happened?**

The plan approval prompt was open when you pressed it. At that prompt, where Claude presents its finished plan and asks how to proceed, `Shift+Tab` counts as approval, and approving a plan exits plan mode so that Claude starts editing.

To leave without approving, the order matters. If the approval prompt is showing, press `Esc` first, then `Shift+Tab`. If no approval prompt is open, `Shift+Tab` by itself takes you out of plan mode.